The Zoom plugin's team-chat rate-limits reference, part of the partner-built Zoom plugin in Anthropic's knowledge-work-plugins GitHub repository, recommends three remedies for a Zoom Team Chat integration that gets throttled, meaning held back for exceeding a rate limit. First, add retries with exponential backoff, in which the wait grows after each failed attempt. Second, batch work where possible. Third, avoid calling list endpoints repeatedly, and cache their results instead.